The team behind a math tutoring app wants its logs to answer two questions about every reply from Claude: why the reply ended, and where the tokens went. So far the developer has guessed at both from the length of the returned text.

Guessing is unnecessary, because the response of the Claude API's Create a Message endpoint already carries this information. It includes a stop reason, which says why Claude stopped generating. It also includes a usage object with token counts, among them cache token counts (tied to prompt caching) and thinking token counts (tied to Claude's thinking).

The developer can drop the length heuristic and store the stop reason and the usage object from each response beside the tutoring session's ID. The Create a Message API reference on platform.claude.com defines the response fields and the stop reasons, along with the streaming event types.